Overnight, a marina's weather-bulletin service was repointed from Claude Sonnet 5 to `claude-sonnet-5-6`, and the morning log holds nothing but a 400 `invalid_request_error`:

```text
"thinking.type.disabled" is not supported for this model. Use "thinking.type.adaptive" and to minimize thinking, set "output_config.effort" to "low".
```

The Python code still sends `thinking={"type": "disabled"}`, which Claude Sonnet 5.6 rejects because it can't run with thinking turned off. Messages API code from Claude Sonnet 5, 4.6, 4.5 and 4 or Claude Haiku 5.5 and 4.5 that uses this setting gets this message. Code from Claude Sonnet 5.5 sends `thinking={"type": "between_tools"}` instead and gets the same error, naming `"thinking.type.between_tools"`.

The message itself gives the fix. The developer sends `thinking={"type": "adaptive"}`, which lets the model determine when and how much to think, and `output_config={"effort": "low"}` to minimize thinking.